**Q: Why is Terraform hunting for `hashicorp/anthropic`? I never wrote that name anywhere.**

Some module in your configuration uses the Anthropic provider without declaring where it comes from. When a module lacks its own `required_providers` entry, `terraform init` tries `hashicorp/anthropic` in place of the official `anthropics/anthropic` and stops. A correct declaration in the root module doesn't cover child modules. Check every module that uses the provider and add this to each one that is missing it:

```hcl
terraform {
  required_providers {
    anthropic = {
      source = "anthropics/anthropic"
    }
  }
}
```

Note that this entry has no `version`. The version constraint, such as `"~> 0.3.0"` or the newest minor version of this beta provider on the Terraform Registry, is set only in the root module.